`data-consolidate`, a skill in Anthropic's Claude for Manufacturing plugin, ends its run by emitting two outputs. The first is the consolidated dataset, delivered as an XLSX file, which joins the plant's scheduled exports and connector data. The second is a data quality report, delivered as HTML. Producing the pair is the last step in the skill's quick-start sequence.